An agent built with the Claude Agent SDK might use Haiku for its subagents and Opus for the main agent, and its developer may want to know how many tokens each model consumed. A single total can't answer that. The result message of the `query()` call carries a breakdown keyed by model name, with token counts and an estimated cost (computed on the client, not billing data) for each. In TypeScript the breakdown is `modelUsage`, and in Python it is `ResultMessage.model_usage`.